A home-renovation estimator uses several Claude models, and its developer adds a settings switch labeled "reasoning on/off" plus one assumed depth level for them all.

The lineup works differently. Adaptive thinking lets the model decide how much to think, steered by the effort parameter. On Claude Fable 5.2, Claude Opus 5.6 and Claude Sonnet 5.6, adaptive thinking is always on, so an off position makes no sense for them. Claude Haiku 5.5 supports adaptive thinking but is not listed as always on.

The single depth assumption also fails. On the Claude API, effort defaults to `high` for Claude Fable 5.2 and to `medium` for Claude Opus 5.6, Claude Sonnet 5.6 and Claude Haiku 5.5. The developer replaces the switch with an effort selector and sets effort explicitly whenever a level other than the default is wanted.